**Q: Rule of thumb wanted: at what point should I drop the advisor and just run the big model?**

Drop it when the executor (the model doing the task) consults the advisor (the stronger model it asks for help) on most tasks. At that rate, the consultations cost more than running the stronger model directly.

Anthropic measured this on Chartography, a chart-reading benchmark, on Claude Managed Agents on August 30, 2026. Claude Opus 5 at low effort with a Claude Fable 5.1 advisor averaged 65.0. Claude Fable 5.1 alone at `medium` effort scored 67.5, which is the same result within run-to-run noise. The pairing cost about 1.8 times as much per task, and its advisor was consulted on 88% of tasks.